**We built an agent on the Claude API that searches the web, runs code, and connects to MCP servers. Management wants it on Bedrock's `bedrock-runtime`. Will it port over unchanged?**

It won't. Claude on Amazon Bedrock's `bedrock-runtime` endpoint lacks three groups of features that agents often depend on:

- **Server-side tools:** code execution, web search, web fetch, and advisor
- **Agent infrastructure:** Agent Skills, the MCP connector, and programmatic tool calling
- **Claude Managed Agents**

If your search, code running and MCP access come from the web search tool, code execution tool and MCP connector, all three are affected. Tool use in general does work on this endpoint, including the Bash, computer use, memory, and text editor tools.